**We can't cover every attacker technique at once. I'm guessing stolen credentials and movement between systems matter most when agents are involved?**

That guess lines up with Anthropic's Zero Trust for AI agents guide. When mapping detection coverage against MITRE ATT&CK, the standard vocabulary of attacker techniques that most detection tools already use, the guide says to prioritize lateral movement and credential access. Its reasoning is that those two areas are where AI-accelerated attackers will get the most leverage from compromised agent identities.